**Q: `OTEL_RESOURCE_INCLUDE_HOST=1` is in my shell profile, and terminal sessions report the machine name fine. Sessions I open from the desktop app don't, and neither do cloud ones. What's different?**

What launched the Claude Code session matters. A local session started by the desktop app does inherit some variables from your shell profile, but `OTEL_RESOURCE_INCLUDE_HOST` isn't among them. Put it under `env` in managed or user settings instead:

```json
{
  "env": {
    "OTEL_RESOURCE_INCLUDE_HOST": "1"
  }
}
```

For a Desktop SSH session, set the variable on the remote machine. Cloud sessions in an Anthropic-hosted environment are different: Claude Code doesn't add `host.name` or `host.id` there at all. Wherever the attributes are supported, they need Claude Code v2.1.326 or later.